**Worked example: a first session with the Lens Studio extension for Claude**

Suppose a developer wants to make a Snapchat Lens that puts a tiger face mask on the wearer and plays music. The example below applies the features claimed in the Claude marketplace listing for the Lens Studio AI extension, a plugin for building Lenses in natural language.

The developer has Lens Studio open. Because this is her first use of the extension, an authentication permission prompt appears and she accepts it. In later sessions she will not have to do so again.

She starts by describing the Lens in a few sentences, relying on the listing's claim that complete Lenses can be built from text descriptions. For the tiger look she asks for a face mask and a striped texture, both of which are among the things the listing says the extension generates with GenAI (generative AI), along with 3D models.

Next she needs a soundtrack. The listing says the extension can search libraries for music, packages, and assets and install what it finds, so she asks it to look for a track. She then adjusts the scene by conversation, since scene objects, components, and assets can be manipulated that way.

If the Lens misbehaves, she has two routes. She can ask the extension to debug and analyze it with AI-powered insights, or she can have it query Lens Studio's knowledge base for help and best practices.